The system message carrying `output_config.effort`, which changes effort mid-conversation on the Claude API while preserving the prompt cache, is available on ten models:

- Claude Fable 5.2 and Fable 5.1
- Claude Mythos 5.2 and Mythos 5.1
- Claude Opus 5.6, Opus 5.5 and Opus 5
- Claude Sonnet 5.6 and Sonnet 5.5
- Claude Haiku 5.5 (thinking on only)

Requests need the beta header `mid-conversation-output-config-2026-07-01`. The list is shorter than the one for plain mid-conversation system messages.